Vega's detection skills loop uses three kinds of skills when a detection fires. Triage skills decide whether the alert escalates to an incident and attach their reasoning. Investigation skills analyze the incident before a human looks at it: they form a hypothesis, gather evidence and draft an explainable conclusion with recommended next actions. Optimization skills write approved verdicts back into the detection. Engineers sign off on every change. Detection skills are Vega's open standard built on Anthropic's Agent Skills format.